**Q: Found NaNs and infinities in my count matrix. How do I clean that up for scvi-tools?**

The scvi-tools troubleshooting guide in Anthropic's bio-research plugin attributes NaN or Inf values to missing values or corrupted data. Its procedure first counts the NaN, Inf and negative entries in `adata.X`. It then replaces NaN and Inf with 0, clips the matrix so that nothing is negative, and stores the result back in the AnnData object as a CSR sparse matrix:

```python
import numpy as np
from scipy.sparse import csr_matrix

X = adata.X.toarray() if hasattr(adata.X, 'toarray') else adata.X
print(f"NaN count: {np.isnan(X).sum()}")
print(f"Inf count: {np.isinf(X).sum()}")
print(f"Negative count: {(X < 0).sum()}")

X = np.nan_to_num(X, nan=0, posinf=0, neginf=0)
X = np.clip(X, 0, None)  # Ensure non-negative
adata.X = csr_matrix(X)
```